A florist has spent a conversation shaping a weekly report to her liking, only to learn that it cannot run by itself in her setup. She asks whether there is any point in keeping it, or whether she will be describing it from scratch next week.

There is a point. The chain-seams guide in Anthropic's Small Business plugin says to save the report definition either way, whether or not real scheduling is available. Saving is the part that does work, and it is what makes the rerun cost nothing. For the method, the guide points to the saved-reports pattern in the `report-builder` skill, which also handles the read-only-folder case honestly.

Saving is separate from scheduling, however. The plugin has no scheduler, so without a real scheduled task from the runtime, the florist still triggers the saved report herself.